An electronics engineer named Ingrid has Claude Code operate a hardware control panel that has no CLI or API. On her large display the panel's labels are tiny, and Claude can't make out some of them. She considers writing a script to shrink the screen captures, guessing they are too big.

No script is needed. Claude operates the panel through computer use, the Claude Code CLI feature for seeing and controlling macOS apps (Pro, Max and Ultra plans; public beta on Team and Enterprise). Claude Code already downscales large screenshots automatically before it sends them to the model.

Downscaling can leave small text or controls too small for Claude to read. The remedy is inside the app itself: Ingrid should increase the size of the panel's text and controls there, so that they remain readable after the screenshot has been downscaled.